An application still running on `claude-sonnet-4-6`, `claude-opus-4-5-20251101` or `claude-haiku-4-5-20251001` can reference uploaded files by ID, provided the model supports the type of file in question. The same holds after a move to `claude-opus-5-6`, `claude-sonnet-5-6`, `claude-haiku-5-5`, `claude-fable-5-2` or `claude-mythos-5-2`. All eight of these model IDs appear among the supported models of the Files API on Claude Platform.